A volunteer at a community computer club plans to hand out USB sticks containing FFmpeg 7.0.2, some for free and some for a small fee, and asks what she owes the people who take them. The third-party notices of the GitHub repository anthropics/skills list FFmpeg 7.0.2 under the GNU General Public License v3.0 and reproduce the license.

Its preamble says that anyone who distributes copies of such a program, "whether gratis or for a fee," has three duties. She must pass on to recipients the same freedoms she received. She must make sure they receive or can get the source code. She must show them the license terms "so they know their rights." The preamble explains these as responsibilities to respect the freedom of others, meant to prevent anyone from denying users these rights. Charging or not charging leaves the duties unchanged.